The `max` value of the effort parameter is something to test on intelligence-demanding tasks with Claude Opus 4.8, not a setting to assume is best. Effort tunes Claude's intelligence versus token spend. At `max`, some use cases gain performance, but the increased token usage might show diminishing returns, and the setting can sometimes be prone to overthinking.